**Do I need to save every number I use to pick a winning prompt variant?**

*I'm iterating on my Claude app against a fixed eval. I checked a few extra numbers in a chat session and they favor variant 3. Can I just go with it?*

Not yet. In hill-climbing (run the eval, change something, rerun), every metric that informs your choice of variant should be recorded before you choose. It belongs on the result rows, in the status table and in the report. A teammate should be able to open the flow directory, `.claude/hillclimb/<flow>/`, and verify each number from `report.html`, `narrative.md` and the per-variant `vN/` files. If confirming the choice requires your chat history, the record is incomplete.